A typical shell call to the Claude API involves a hand-written JSON body passed to `curl` and a `jq` filter to read the answer. Both pieces can be dropped. The body can come from typed flags or from YAML piped to stdin, and the wanted fields can be extracted by giving a GJSON path to the `--transform` flag. The tool that offers these features is the Anthropic CLI, whose command is `ant`.